Access to `role` and `content` is lost in RBS signatures that type a value as `Anthropic::MessageParam` under v2 of the Claude API Ruby SDK (API version `2026-10-21`). The fix is an alias for the union of the three role classes: `Anthropic::Models::message_param`, or `Anthropic::Models::Beta::beta_message_param` for beta messages. Signatures that already mention the alias deserve a second look, because before v2 it stood for the hash form of a message.